Resumable Messages, a beta feature of Claude Platform, changes how the web fetch tool's `max_uses` parameter is applied. Ordinarily `max_uses` limits the fetches in one turn. When a turn is resumed with a resumption token, the limit applies to each request instead of the whole turn, so the turn can make more than `max_uses` calls in total.